StackBlitz, the company that makes the vibe coding tool Bolt, was one of the earliest teams to go all in on the Claude Agent SDK, according to Anthropic's case study. Extended experience building on the SDK showed Founding Engineer Dominic Elm how flexible the platform is. In his words, "The way it's currently shaped just allows you to build almost any workflow."